`CLAUDE_CODE_PACKAGE_MANAGER_AUTO_UPDATE` is a variable added to Claude Code in version 2.1.129. It applies to installations made with Homebrew or WinGet. When it is set on such an installation, Claude Code runs the upgrade command in the background and prompts the user to restart.

```
CLAUDE_CODE_PACKAGE_MANAGER_AUTO_UPDATE
```